`StopReason::MaxTokens` means a Claude API reply was cut off, and the remedy is a higher `max_tokens`. In the beta Rust SDK it appears as `Some(StopReason::MaxTokens)` in `message.stop_reason`. A common pattern deals with refusals and truncation first, then prints `message.text()` for everything else.

```rust
use anthropic::types::messages::StopReason;

match message.stop_reason {
    Some(StopReason::Refusal) => eprintln!("Refused: {:?}", message.stop_details),
    Some(StopReason::MaxTokens) => eprintln!("Cut off: raise max_tokens"),
    _ => println!("{}", message.text()),
}
```